**One run, two costs**

A dashboard says that a legal-template drafting tool's latest Claude eval run was cheap. The finance spreadsheet, which multiplies all input tokens by one flat rate, says the same run cost several times more. The tool sends a long shared prompt that is mostly served from the prompt cache.

Both figures can be arithmetically right, because they use different pricing bases. On the Claude API, cached input is billed well below fresh input, at a rate that differs by model, so cache-adjusted and flat accountings separate fast when the cache rate is high. One run's reported cost can differ severalfold across bases.

A cost-reduction search therefore locks and states its basis up front: which price sheet applies, whether costs are cache-adjusted, and whether promo or standard pricing is used. Every later comparison uses that basis.